**Agent panel keys in Claude Code agent teams**

The agent panel sits below the prompt input in the lead's terminal and lists the teammates of a Claude Code agent team, an experimental feature. Its keys are:

* **Up and down arrows** select a teammate.
* **Enter** opens the selected teammate's transcript so you can message it directly.
* **Escape** clears the selection.

Escape behaves differently while you're viewing a teammate's transcript: there it interrupts that teammate's current turn.